**Q: What does a tool call look like inside the code Claude writes for Programmatic Tool Calling? Keyword arguments?**

It is a Python function call that takes the tool's input as a single dictionary. Programmatic Tool Calling (PTC) on the Claude API lets Claude call your tools from code that runs in the code execution environment. In the Claude Cookbook example (November 24, 2025), claude-sonnet-4-6 called the mock tool that checks an employee's custom travel budget like this:

```python
get_custom_budget({'user_id': emp_id})
```

The function carries the tool's name, and the dictionary holds the input fields. The matching Tool Use block in the response shows the same shape as its input, for example `{"user_id": "ENG003"}`.